Provenance for a hillclimb eval report on Claude Platform consists of four values: the relative path of the data directory, a file count, a sha256 hash over sorted pairs of relative path and file hash, and an ISO 8601 generation time. They are stored as `path`, `n_files`, `content_sha` and `generated_at`. The report presents them in a grey bar at its head. In `state.json`, the file passed from adapter to renderer, they live in a top-level object called `source`, which may be left out.